**Q: I'm scripting Claude Code in a pipeline. Should I just let it discover whatever config is in the directory, like it does when I use it by hand?**

Usually not. Non-interactive runs, meaning `claude -p` or the Claude Code TypeScript and Python SDKs, do search for local `CLAUDE.md` files, settings and MCPs by default. For scripted use, though, you'll generally want to state those inputs yourself with flags: `--system-prompt` for the system prompt, `--mcp-config` for MCP servers, and `--settings` for settings, among others. Once your script supplies these explicitly, add the `--bare` flag as well, which makes startup about 10× faster than the default.